**Five misreadings of the MCP tunnel Compose file, corrected**

The MCP tunnels quickstart runs a local tunnel with Docker Compose so that Claude can call a private MCP server. The feature is in research preview on Claude Platform. These corrections concern its `docker-compose.yaml`, which includes this service:

```yaml
cloudflared:
  image: cloudflare/cloudflared@sha256:0e56c13c7058fcef9c4f0e7d83372f82330548dbf8f8b366f3d8b506526d93b2
  command: tunnel --no-autoupdate run --url http://localhost:8080
  environment:
    - TUNNEL_TOKEN
  network_mode: "service:mcp-proxy"
  restart: unless-stopped
```

**"Someone forgot the token's value."** The bare name is how the file is written. The value is set in the shell beforehand: `export TUNNEL_TOKEN='eyJ...'` on macOS or Linux, `$env:TUNNEL_TOKEN = "eyJ..."` in Windows PowerShell.

**"The domain goes to cloudflared too."** Both values are copied from the tunnel's **Connection** section in the Claude Console, the **Token** after clicking the eye icon. The token is what `cloudflared` receives. The **Domain**, such as `abcd1234.tunnel.anthropic.com`, is exported as `TUNNEL_DOMAIN` and goes into the server certificate and the proxy's `tunnel_domain`.

**"The `--url` should name the MCP server."** It names `http://localhost:8080`. That port matches the proxy's `listen_addr: ":8080"`, and the service's `network_mode` refers to `mcp-proxy`.

**"The tunnel stack is all three services."** The stack is the proxy and cloudflared. The sample MCP server, `hello-mcp`, is a separate container beside them.

**"Every image is pinned by digest."** Two are pinned by sha256 digest: `us-docker.pkg.dev/anthropic-public-registry/images/mcp-proxy` and `cloudflare/cloudflared`. The sample server uses the tag `python:3.13-slim`. The restart policy, `restart: unless-stopped`, is on all three services, and each volume in the file ends in `:ro` for read-only.